A scheduled deployment's session may not start at the precise moment shown in `upcoming_runs_at`, because that list reports the configured schedule exactly while real execution is spread out to distribute load. In Claude Managed Agents (beta), the spread is up to 15 percent of the time between runs, bounded by a 5-second minimum and a 9-minute maximum. This offset is called jitter.